A team that reaches Claude through a partner-operated platform should look to that partner for retirement timing, because partner-operated platforms decide their own schedules. A team on an Anthropic-operated platform follows Anthropic's status for each model instead. This split applies to Claude Sonnet 4.5, which Anthropic-operated platforms have already retired. Anyone planning a move away from it can find the date and suggested successor under Model deprecations.